**Q: Zoom App: how to detect whether it's open in a meeting, a webinar or the main client?**

`zoomSdk.getRunningContext()` answers that in the Zoom Apps SDK (`@zoom/appssdk`). It returns an object with a `context` field, a string naming where the app is running.

```javascript
const { context } = await zoomSdk.getRunningContext();
// 'inMeeting' | 'inMainClient' | 'inWebinar' | 'inImmersive' | ...
```

The values shown in the API reference of the Zoom plugin for Claude are `'inMeeting'`, `'inMainClient'`, `'inWebinar'` and `'inImmersive'`. That list ends with an ellipsis, so those four are not presented as the complete set of possible values. The method belongs to the SDK's Context APIs category.